A media-sector consultant looks up a social app by its brand name in a financial database and gets back a small company in the Netherlands that has nothing to do with the app. The sector seed reference (`sector-seeds.md`) of the S&P Global plugin's funding-digest skill, in the anthropics/financial-services repository, warns about exactly this mismatch.

The brand name "Lemon8" resolves in S&P Global to Lemon8 B.V., a small Dutch company, and not to the ByteDance social media app. The reference therefore says not to use Lemon8 as a seed, meaning a starter company for a sector search. It adds that ByteDance's apps are subsidiaries and do not have independent funding rounds. The Consumer Social / Media seeds it does list are Discord, Reddit and Substack.